An energy company's platform team deploys with Argo CD in one cluster and plain manifests in another. They need to take down one copy of the stack that links Claude to their outage dashboard, and the Helm recipe ends with an uninstall command that doesn't fit their tools.

For a Claude Enterprise MCP tunnel install managed by Argo CD or `kubectl apply`, leave out `helm uninstall`. On Argo CD, turn off automated sync first. Then scale to zero and wait for the pods:

```bash
kubectl -n mcp-tunnel scale deployment/mcp-tunnel --replicas=0
kubectl -n mcp-tunnel wait --for=delete pod --timeout=330s \
  -l app.kubernetes.io/instance=mcp-tunnel,app.kubernetes.io/component=gateway
```

Finish the removal once the pods are gone. On Argo CD, delete this install's Application. With `kubectl apply`, delete the resources in this install's manifests from the cluster. Use the departing install's own cluster context and name throughout.